Some agentic AI rollouts are thoughtful while others generate incidents, and Anthropic says there are patterns that set the two apart. Those patterns, together with the priorities of CISOs whose agentic AI deployments already run at enterprise scale, give security leaders a view of where their peers are landing. Anthropic covers both in its on-demand webinar "Secure the Advantage: A CISO's Guide to Agentic AI".